**Three `mcp-client` headers, from oldest to newest**

`mcp-client-2025-11-20`, `mcp-client-2026-09-15` and `mcp-client-2026-11-21` are beta headers for the Messages API's Model Context Protocol (MCP) connector. They differ in two capabilities: pinned tool lists (a fixed copy of a server's tools) and images returned by MCP tools.

- `mcp-client-2025-11-20` offers neither capability.
- `mcp-client-2026-09-15` offers pinned tool lists but no images.
- `mcp-client-2026-11-21` offers both, except for images that the API leaves out.

Send just one of them, chosen from those that your platform accepts.